Claude Opus 5.6 accepts replayed `thinking` blocks from three models beyond those it has in common with Claude Sonnet 5.6: Claude Fable 5.2, Claude Mythos 5.2 and Claude Sonnet 5.6 itself. Claude Sonnet 5.6 does not read the Fable 5.2 or Mythos 5.2 blocks. The shared list on the Claude API covers Claude Opus 5.5, Claude Sonnet 5.5, Claude Haiku 5.5, Claude Opus 5 and earlier Opus, Sonnet and Haiku models.